**We want an LLM to draft an Agent Skill from stuff our team already has. What's worth digging up?**

Look for project-specific material in five groups:

- Internal documentation, runbooks and style guides.
- API specifications, schemas and configuration files.
- Code review comments and issue trackers, which capture the concerns that keep recurring and what reviewers expect.
- Version control history, with patches and fixes being especially useful, since what actually changed reveals patterns.
- Real-world failure cases together with how they were resolved.

Feed what you collect into the LLM and ask it to synthesize the skill from that material. Project sources like these work better as input than generic references do.